Tomás has just edited the agent definition for his team's automatic bug fixer and published the change. He wants to be sure the next unattended fix will still run from start to finish.

His fixer is the Sentry autofix quickstart for Claude Managed Agents, found in the `anthropics/claude-quickstarts` repository. Its README asks for a manual check each time `ant apply`, the `ant` CLI command that syncs the agent definition, publishes a new agent version. In the Managed Agents Console, Tomás confirms two things. The five Sentry MCP tools must still be enabled with **always allow**, and the rest of Sentry's tools must remain disabled.

The first check matters because a permission that drifts to `always_ask` parks the session with nobody there to answer, and no pull request opens. The second preserves the quickstart's design, in which only Sentry's reading tools plus Seer are enabled.